**Finding repositories and access settings in Claude Tag**

Noor administers Claude Tag for a large company with dozens of connected GitHub accounts and thousands of private repositories. She could not find one private repository in search, and she also wants to know where Claude's access is now listed.

The Claude Code 2.1.302 changelog reports two relevant changes to Claude Tag admin settings. Repository search was improved to cover up to 100 connected GitHub accounts. It also finds private repositories past the first 5,000 of a GitHub App install, so Noor can try her search again if her repository lay beyond that point.

The changelog also says the admin settings were changed to organize Claude's access into four tabs:

- Bundles
- Connectors
- Skills and plugins
- Channels

Noor looks through those four tabs to review what Claude can access.